An architect sketching a quarry operator's shift-handover summarizer draws an arrow labeled "public keys" from the company's SPIFFE identity system to Anthropic, then stops, unsure whether Anthropic pulls the keys or the company hands them over.

Either direction works. Workload Identity Federation for the Claude API offers two modes, and a SPIFFE trust domain needs one of them.

In `discovery` mode, Anthropic reads an OIDC discovery document from the trust domain. The endpoint has to be a publicly reachable HTTPS URL and has to satisfy Anthropic's constraints on URL fields. With SPIRE, the OIDC Discovery Provider serves it.

In `inline` mode, the operator exports the JSON Web Key Set (JWKS), the set of keys used to verify token signatures, and registers it directly with Anthropic.

If the quarry can expose a public HTTPS endpoint, `discovery` fits; otherwise the architect labels the arrow `inline`.